**Q: Our reporting job runs once a month. Can it fetch the results of a Claude batch that we created right after the previous run?**

That schedule is likely to miss the window. Results from the Message Batches API, which runs Messages API requests asynchronously, are available for 29 days after the batch's creation. A gap of 30 or 31 days between creating the batch and fetching its results is longer than that.

The clock starts at creation, not at completion. A batch that spends many hours processing has already used that part of its 29 days by the time it ends. Retrieve the results soon after the batch finishes and save them in your own storage, then let the monthly job read your copy.